**Q: My hand-rolled message thread loop replays on any 404. I've just added strict tools. Is that existing recovery enough when the output fails to match the schema?**

Handle this case explicitly rather than waiting for a 404. On a message thread (Messages API beta `message-threads-2026-08-12`, a short-lived server-side copy of the conversation), output that never matches its schema shows up as `stop_reason: "schema_enforcement_failed"`, or as an `error` event on a stream. The API might not store that response.

In a hand-written loop that uses a schema or strict tools, leave the failed response out of your local history. Then start a new thread without it, using `"thread": {"type": "create"}` and the full remaining conversation. If you use the SDK's thread helper, be aware that it can keep the failed response.